# Launch checklist: answering tool calls that come from Claude's code

Use this list before shipping a Python client for programmatic tool calling on the Claude API, where a supported model such as `claude-opus-5-6` calls your tools from code in a code execution container (`code_execution_20260120` or later). The code pauses at each call until your client returns a result.

**1. Each description states the output format.** Say whether the tool returns JSON and spell out the schema. Told that the output is JSON, `claude-opus-5-6` attempts to deserialize it and process it in code, and fuller schema detail improves that handling.

**2. Logs tie every call to its code run.** A programmatic `tool_use` block carries `caller.tool_id`, which equals the `id` of the `server_tool_use` block whose code made the call. Given the response's `content` as a list of dicts:

```python
runs = {b["id"]: b for b in content if b["type"] == "server_tool_use"}
for b in content:
    if b["type"] == "tool_use" and b["caller"]["type"] != "direct":
        run = runs.get(b["caller"]["tool_id"])
```

**3. The reply carries the container ID.** Passing the ID back, as in `container="container_xyz789"`, reuses the container and keeps its state. While a programmatic call awaits your result, the ID is mandatory, and a request that lacks it is rejected.

**4. Tool handlers finish in time.** After about 4 minutes the waiting call times out, and a `TimeoutError` is raised inside Claude's code. Part of that time has passed before you see the paused response, because the clock starts when the code makes the call.

**5. No timer reads `expires_at` as the deadline.** On a paused response, that timestamp in the `container` field lies later than the call's timeout.